**Q: My manager wants a dashboard with a summary of our organization's activity, and I'm building the backend in Rust. Which SDK call gives me the summaries?**

The Anthropic Rust SDK has a summaries resource under the beta organization analytics namespace. The call is `client.beta().organization().analytics().summaries().list(...)`, and it takes a `SummaryListParams` value.

That method sends `GET /v1/organizations/analytics/summaries`. Awaiting it returns `Page<BetaAnalyticsSingleDayActivitySummary>`, so the result is a page whose items are single-day activity summaries. `list` is the only method on `summaries()`, which means there's no `retrieve` for an individual summary. The accessor is plural, `summaries()`, while the parameter type is singular, `SummaryListParams`.